**How to set up Claude-issued auth for a connector**

Claude-issued auth (beta) is an identity source for Enterprise-managed auth on Claude Team and Enterprise plans: Claude signs members into a connector without an identity provider. Repeat this procedure once for each connector.

**Check first**

- The connector's provider must support Claude-issued auth.
- You need an admin of the connected service who can add a trusted issuer to your workspace. That may be you.
- Users are matched by email, so each person's Claude email must match the email on their account in the service.
- Some providers add requirements of their own, such as SSO on their side. Their setup guide lists them.

**Steps**

1. Go to Organization settings > Connectors and select the connector.
2. On the Configuration tab, click "Set up" next to Managed authorization.
3. On the Connect step, select "Claude-issued" under Identity source.
4. Copy the issuer URL.
5. In the service's admin console, add that URL as a trusted issuer for your workspace, following the provider's setup guide linked from the Connect step. If you don't administer the service, send the URL and the guide to someone who does.
6. If the service gives you a workspace or tenant ID, paste it into the tenant field in Claude.
7. Click "Test connection", then "Enable and continue."
8. Choose who gets the connector. All roles get it by default.

**When step 7 fails**

Confirm three things: the issuer URL is trusted in the correct workspace, the tenant ID is correct, and the workspace has an account with your own email address.